The evaluator-optimizer workflow is an agent pattern that Anthropic published in the Claude Cookbook on December 19, 2024. It splits work between two large language model (LLM) calls. One call, the generator, produces a response to a task. A second call, the evaluator, assesses that response and writes feedback. The two steps repeat in a loop, so each new response can take the evaluator's comments into account.